**Claude's jurisdiction-comparison legal artifact**

The jurisdiction-comparison artifact is a ready-made template in Anthropic's Claude for legal teams. The user names a legal question and the countries or states that matter. Claude answers that question for each jurisdiction in a single table, marks whether each answer is yes, no or conditional, and links every cell to the law it relies on.